The word-editing shortcuts in Claude Code follow readline conventions at all times. Someone who finds `keybindingFlavor` in `~/.claude/settings.json`, `.claude/settings.json`, or `.claude/settings.local.json` is looking at a deprecated key that does nothing, so editing its value will not move those shortcuts away from readline behavior.